**Getting answers with no reasoning step on the Anthropic API**

Tomás writes data-cleaning scripts and pays for Claude Code with an Anthropic API key. He wants the model to reply without first producing its extended thinking, the reasoning Claude writes before responding. He chose `sonnet` in `/model`, yet the thinking toggle refuses to turn off.

The alias is the cause. Aliases such as `sonnet` point to models on which thinking can't be turned off; on the Anthropic API, `sonnet` gives Sonnet 5.6. Claude Code does allow thinking to be disabled on the Anthropic API for models such as `claude-opus-5`, `claude-sonnet-5`, and `claude-haiku-4-5`, but he has to name the model by its ID:

```text
/model claude-sonnet-5
```

With Sonnet 5 selected this way, `Option+T` on macOS or `Alt+T` on Windows and Linux turns thinking off for the session.